Planning ended with 120 tickets chosen for a large platform team's next iteration, and two others dropped from the current one. The delivery lead wants to move them all in Jira Cloud without dragging cards.

The Jira API reference in the jira-api skill of Anthropic's claude-tag-plugins repository gives `POST /rest/agile/1.0/sprint/{id}/issue` for moving issues into a sprint. The body lists issue keys:

```json
{"issues": ["PROJ-1", "PROJ-2"]}
```

Each request takes at most 50 issues, so his 120 tickets need three requests, for example 50, 50 and 20.

The two dropped tickets go to the backlog, which holds issues that are not in a sprint. `POST /rest/agile/1.0/backlog/issue` moves them there, and its body is also an `issues` list.